Print-shop customers ask a Java chatbot for the combined weight of two paper orders. The developer expected to dig values out of raw JSON and send back a `double`, and neither step matches how the SDK works.

Under the tool runner (beta) in the Claude API's Java SDK, a `BetaRunnableTool` pairs an input class with a function that runs when Claude calls the tool. The function receives the arguments already parsed, as an instance of that class. It returns a `BetaToolResultBlockParam.Content`, and text is wrapped with `BetaToolResultBlockParam.Content.ofString()`:

```java
@JsonClassDescription("Add two weights together")
static class AddWeights {
    @JsonPropertyDescription("First weight")
    public double a;

    @JsonPropertyDescription("Second weight")
    public double b;
}

BetaRunnableTool addWeights = BetaRunnableTool.of(
    AddWeights.class,
    input -> BetaToolResultBlockParam.Content.ofString(String.valueOf(input.a + input.b)));
```

Structured results such as numbers or JSON objects are encoded as a string first, which `String.valueOf` does here.